**Q: I've only just started with Claude Code, and I assumed the Prisma plugin could read my data but not set anything up or change anything. Is that how it works?**

No, it goes further than reading. The Prisma plugin for Claude Code connects to Prisma Postgres databases, and its marketplace listing names five things that users can do through that connection. They can provision new database instances, run schema migrations (changes to the database's structure), execute SQL queries, analyze data and manage connection strings. Provisioning and migrations both create or alter things, so the plugin is not limited to lookups. All five tasks are done through conversational prompts: the user describes the job to Claude Code in plain language, and the work is carried out against the Prisma Postgres database.